One "no" among four answers is enough to pause a DMCA takedown draft, while four "yes" answers make the sender's good-faith belief colorable. The sender must have looked at the accused content itself and not merely a report of it, considered fair use, ruled out licensing (no prior deal, no implied license, no covering Creative Commons grant), and confirmed either ownership of the work or takedown authority through an exclusive license. This checklist is Step 4 of send mode in `/ip-legal:takedown`, the takedown skill of the ip-legal plugin in Anthropic's claude-for-legal repository.